**Q: Our serializer discards any content block with no text in it. Harmless for Claude Fable 5.2?**

It isn't, if that rule catches `thinking` blocks. With Claude Fable 5.2, you pass every `thinking` block back to the API unchanged on every turn, and empty ones are included in that rule. A block having nothing visible in it is no reason to remove it.

Exempt `thinking` blocks from the cleanup step, and check that nothing else in your pipeline filters or rewrites them between receiving a response and sending the next request. Adaptive thinking is always on for Claude Fable 5.2 and can't be disabled, so any code that stores its conversations has to handle these blocks.